**An escape-room puzzle tester that shouldn't look up answers**

To judge whether puzzles are solvable, a game designer hands an agent the clue files and lets it work. The test means little if the agent can search online or open a page with a similar riddle. It still needs the shell and the file tools.

Claude Managed Agents (beta) can drop individual built-in tools from its toolset. Give each of the two web tools an entry in the `configs` array with `enabled` set to `false`:

```json
{
  "type": "agent_toolset_20260401",
  "configs": [
    { "name": "web_fetch", "enabled": false },
    { "name": "web_search", "enabled": false }
  ]
}
```

Both entries are needed, since `web_fetch` retrieves content from a URL and `web_search` searches the web. The other six tools (`bash`, `read`, `write`, `edit`, `glob` and `grep`) remain enabled by default.